PHP and Go write the MCP acronym in full capitals, as `allowMCPServers` and `AllowMCPServers`, whereas Java has `allowMcpServers` and C# has `AllowMcpServers`. All four are the `allow_mcp_servers` flag of a Claude Managed Agents (beta) environment. The other fields split the SDKs into pairs. Java and PHP share `allowedHosts` and `allowPackageManagers`. C# and Go share the capitalized `AllowedHosts`, `AllowPackageManagers`, `Name`, `Packages` and `Networking`, which correspond to `allowed_hosts`, `allow_package_managers`, `name`, `packages` and `networking`.